# Decision guide: fix the shared channel or move the work in Claude Tag

Claude Tag reaches gateways, AWS roles, Google Cloud identities, and authorization servers through federated connections, which are grouped in bundles. When one is refused in a Slack channel with guests, a Slack Connect channel, or a channel shared across Enterprise Grid workspaces, these questions lead to the right action.

**1. Does the reason begin `request blocked: no rule`?** That HTTP 403 is ambiguous. It can mean the connection isn't usable in this kind of channel, and it also appears when the host isn't allowed. Check both possibilities before changing how the bundle is attached.

**2. How does the bundle reach the channel?** The point of attachment determines whether Claude can use the connection here. If a channel rule is the only thing linking the two, that isn't sufficient in these channels.

**3. Should the outsiders be able to have Claude use the whole bundle?**

- If the guests or the other company's people should, attach the bundle as guest and Slack Connect channels require, and ask again in a new thread.
- If they shouldn't, leave the attachment alone and ask from an unshared, guest-free channel. The same move applies when Claude can't use federated connections in that channel.

**4. Did a routine send the request?** Attaching the bundle directly to the channel may not be enough. A routine can still be refused in Slack Connect, or where a guest is present under the **Channel only** setting. A routine that keeps getting refused belongs in a channel that has no guests and isn't shared, with the bundle attached directly to that channel.